An MCP feature cannot be taken out of the Model Context Protocol specification until its named replacement has been verified as still in the Active state. That verification falls to the Core Maintainers and is a MUST-level duty performed before the removal. When the deprecation SEP named no migration target, there is nothing to confirm. The requirement belongs to the removal procedure in SEP-2596, the Specification Feature Lifecycle and Deprecation Policy created on 2026-04-17.